Advisor iterations in the Claude API are billed separately, at the advisor model's rate. They appear in `usage.iterations` as entries whose `type` is `"advisor_message"`, and each entry names its own `model`. The Claude Cookbook's Python helper `usage_cost(usage, model)`, which turns token counts into dollars, calls itself on each such entry and adds the result to its running total, `cost`:

```python
for it in getattr(usage, "iterations", None) or []:
    if getattr(it, "type", None) == "advisor_message":
        cost += usage_cost(it, model=it.model)
```